`TranscriptionManager::GetAvailableLanguages()` returns a `std::vector<ILiveTranscriptionLanguage*>` in the Zoom plugin's live transcription example for the Zoom Video SDK on Windows. `TranscriptionManager` is the example's own wrapper class. To list the languages, the example loops over that vector and prints each entry's ID from `getLTTLanguageID()`, a colon, and its name from `getLTTLanguageName()`.

```cpp
auto languages = transcriptionManager->GetAvailableLanguages();
for (auto lang : languages) {
    std::wcout << lang->getLTTLanguageID() << L": " 
               << lang->getLTTLanguageName() << std::endl;
}
```